Players of a tabletop-game companion type `/recap` to get a summary, expect replies laid out as parchment-style notes, and never want the agent running on endlessly. On the Claude Agent SDK for TypeScript, slash commands, output styles and `maxTurns` (Python: `max_turns`) covered those three wishes. Where do they go in Claude Managed Agents (beta)?

All three move into the developer's client, because Anthropic runs the agent loop and the client exchanges events with a session. Slash commands and output styles are applied at two points: before the client sends a `user.message` event, or after it receives an `agent.message` event. The companion can expand `/recap` into a full request on the way in and reformat the reply on the way out. For the turn limit, the client counts turns itself in place of `maxTurns`.